**Picking the right size of image for Claude**

Getting good results from a picture starts with resolution. Where you have a choice, skip small or low-resolution versions and give Claude an image of at least 1000x1000 pixels. Very large images run into a different boundary: in a Claude chat, uploaded images can go up to 8000x8000 pixels, which is the chat upload limit on image dimensions.